The performance-report skill belongs to Anthropic's marketing plugin in the GitHub repository anthropics/knowledge-work-plugins and is invoked as `/performance-report`. It supplies reporting templates organized by cadence, and there are three of them. The weekly marketing report is a quick-scan format meant for team standups. The monthly marketing report serves as the standard stakeholder report. The Quarterly Business Review (QBR) is a strategic review prepared for leadership.